**Search result blocks, `context-1m-2025-08-07` and documents in tool results (Ruby)**

Search result content blocks appeared in two releases of the Anthropic Ruby SDK: version 1.2.0 (2025-07-18) and version 1.5.0 (2025-08-08). The `context-1m-2025-08-07` value was added to the SDK's betas in version 1.6.0 (2025-08-12). Version 1.9.0 (2025-09-10) added support for documents in tool results.